Putting a phone number on a Zoom Phone SMS campaign is treated as a write action, and taking it off is treated as a delete action. The Zoom plugin for Claude, published in the anthropics/knowledge-work-plugins repository, lists the matching granular OAuth scopes in its reference file `granular-scopes.md`. Assignment uses `phone:write:sms_campaign_number:admin` or `phone:write:sms_campaign_number:master`. Unassignment uses `phone:delete:sms_campaign_number:admin` or `phone:delete:sms_campaign_number:master`.